**I'd assumed Cogent's gains with Claude were all about fixing things faster. It doesn't reduce the workload on analysts, does it?**

It does, according to the Cogent case study on claude.com, which reports two workload results besides speed. First, the vulnerability noise that requires human review fell by 90%, which leaves security teams more attention for findings that need it. Second, more than 40 hours per month that used to go to manual reporting were reclaimed. Note that the case study attributes those hours in two ways. Its summary lists "40+ hours per month reclaimed from manual reporting per enterprise customer," while its results discussion says individual analysts have reclaimed more than 40 hours per month.